**`user_profile_not_billable` before billing is set up**

`403 user_profile_not_billable` is what the Claude API returns when you bill a new customer organization that linked before setting up billing. Claude Platform linked billing (beta) permits that early link. The code differs from the out-of-credit error, `402 linked_organization_spend_limit_reached`, which goes to an organization that has billing set up but no credit. Ask the customer to buy credits on their Billing page (https://platform.claude.com/spending/billing), then send the request again. A purchase can take some time to apply, so try again later if either error still appears.